**Do I still have to avoid the word "workflow" in Claude Code prompts?**

*I got into the habit of never typing "workflow", because just mentioning my CI workflow would set off the keyword. It's getting tiresome to write around it.*

You can drop the habit. Claude Code 2.1.178 (June 15, 2026) narrowed the workflow prompt keyword so that a passing mention of the word no longer triggers it. It fires only on explicit phrases like "run a workflow" or "workflow:". The same release gave the keyword a purple shimmer highlight. Talking about your CI workflow is fine on 2.1.178 or later, and when you do want the keyword, use one of those explicit phrasings.